**How to roll out Claude Code and Cowork in waves on Claude Enterprise**

Turning on Claude Code and Claude Cowork for everyone on day one is the fastest way to generate unexpected consumption, because both use tokens at a much higher rate than chat. Surface access is the first gate to set, ahead of token-level limits. Role-based access controls (RBAC) provide it: they let an admin manage a group's access to Claude surfaces and its consumption budget as a unit, which is the most scalable way to govern a larger organization.

1. **Define groups by job function.** Each group should match a distinct usage pattern. "Engineering" and "Sales" work better than "North America" and "EMEA," and smart reports scoped to a functional team produce findings specific enough to act on.
2. **Keep the count low.** Begin with 4–6 groups and split one only when its usage patterns clearly diverge. Beyond 8–10 groups, management becomes hard.
3. **Create the groups.** Build them manually or sync them from your identity provider.
4. **Assign a custom role to each group.** The custom role is what grants access. For example, Engineering gets Claude Code while other users see only Chat and Cowork.
5. **Set members' organization role to Custom.** Group-based gating takes effect only for members whose role is Custom. Anyone left on the built-in User role keeps everything that is enabled org-wide.
6. **Expand in waves.** Open the higher-intensity surfaces first to the teams most likely to use them productively, then to others.